At a logistics firm, a dispatcher has moved to the sales team but still appears in the operations team's group in the firm's Claude Enterprise organization. The developer of an internal access tool wants to take him out of that one group without removing him from the organization.

Claude Enterprise groups have a member-removal endpoint in the Admin API. It needs an Enterprise Admin API key with the `write:rbac_groups` scope:

```
DELETE /v1/organizations/rbac_groups/{rbac_group_id}/members/{user_id}
```

The path takes the group's ID and the member's user ID.

One kind of group is handled elsewhere. A `scim` group (`source_type: "scim"`) is provisioned by the firm's identity provider, which owns its membership. If the operations group is one of these, the dispatcher has to be removed from it in the identity provider instead, so the tool should check the source type first.